**I've used BigID for a while, and now I'd like to see just the cases where sensitive stuff ended up in AI systems. Which skill in the Claude plugin narrows things that way?**

Use `bigid-shadowai-and-ai-risk`. This skill in the BigID plugin for Claude triages BigID DSPM security cases scoped to AI risk and Shadow AI. That scope includes credentials or regulated data sitting inside AI/LLM platforms, vector stores, model packages and training datasets. The plugin has a second skill that triages BigID DSPM security cases, `bigid-security-posture`, but `bigid-shadowai-and-ai-risk` is the one whose description scopes it to AI risk and Shadow AI.